**Q: Why no CamSol or TANGO numbers in the binder-gauntlet back-tests?**

The reason is their terms of use. The back-tests page says the dedicated aggregation and solubility predictors Aggrescan3D, NetSolP, CamSol and TANGO carry terms a customer must check before sending proprietary sequences. CamSol is a web server whose terms exclude such sequences, and TANGO carries an academic licence. None of the four was run. The sequence-window heuristic stands in until the predictors are listed in the user's `TOOLS.md`, the file that tells Claude how to call each tool on the user's machine. T-cell epitope load was also left uncomputed; the tool named for it, NetMHCIIpan, has an academic licence.